An instructor running an evening course on web testing is preparing a handout. Her students will use Claude with their browser tests, and she wants to list everything the add-on brings so that they know what to ask for.

The Cypress plugin for Claude bundles six skills, each aimed at one kind of request:

- `cypress-author` creates, updates and fixes Cypress tests.
- `cypress-cloud-cli` runs the cy-cloud CLI to inspect Cypress Cloud data.
- `cypress-cloud-mcp` answers questions about recorded data using the Cypress Cloud MCP server tools.
- `cypress-docs` searches the official Cypress documentation.
- `cypress-explain` explains tests and how Cypress behaves.
- `cypress-tap` drives a Cypress open-mode session through `cypress tap`.

She copies the six names onto the handout exactly as they appear on the plugin's page in the Claude marketplace.